**`{ agent = { id = ..., version = ... } }`: what the entry controls**

This is the shape of an entry that names an agent in `subagents.enabled.predefined_agents` or `workflows.enabled.predefined_agents`, two lists inside an agent's `multiagent_20261001` settings in the Anthropic Terraform provider. The entry determines which version of the named agent runs. A literal `version` stays pinned. A reference to the agent's attribute tracks it:

```hcl
subagents = { enabled = { predefined_agents = [
  { agent = { id = anthropic_beta_agent.researcher.id, version = anthropic_beta_agent.researcher.version } }
] } }
```

With this form, the apply that changes the researcher updates the list too.